**Q: Surely the sandbox's network settings keep my Claude Managed Agents agent off the web? I wasn't planning to touch the tool config.**

Don't count on that. Among the `networking` choices for a Claude Managed Agents environment (the reusable sandbox config), `limited` is the only one that restricts the web tools, and it confines them to the hosts in `allowed_hosts`. Meanwhile a bare `{type: agent_toolset_20260401}` enables both `web_fetch` and `web_search`, so leaving the tool config alone leaves them on.

Turn them off in the agent config, naming each one:

```yaml
type: agent_toolset_20260401
configs: [{name: web_fetch, enabled: false}, {name: web_search, enabled: false}]
```

Always write both entries out explicitly instead of relying on the API default.